**Q: If a worker already wrote out a long lemma, surely the final proof.md from /math-proof:siege can just cite that answer file by name?**

It can't. The FINALIZE BRIEF in the math-proof plugin's siege skill says `proof.md` is read on its own by a referee who cannot open any other file in the run directory. The judge is therefore told never to cite run files in it. The brief lists them: `r*_q*`, `extra_q*`, `*.answer.md`, the verify report, notes and scripts. Every argument that the document relies on must be written out in full inside `proof.md`, and the judge rewrites it from the worker files if needed. A lemma from a worker's answer has to appear with its whole proof.